**Q: Creating a Claude Managed Agents agent on Bedrock. Sent `model` and `name`, got a 400. Why?**

Your request is missing `execution_identity`. On Amazon Bedrock, the beta Create Agent endpoint (`POST /anthropic/v1/agents`) requires this field, and it refuses a request with a 400 error when the request names no role or names an empty one. Add an object that holds the ARN of an IAM role in your account:

```json
"execution_identity": {"type": "aws_role", "role_arn": "<role ARN>"}
```

Check how you sign in as well. Only a caller that signs in as an IAM role can send a role. Since the role is mandatory, that kind of caller is the only one that can create an agent on Amazon Bedrock.